**Reading the effort level from a Claude Code hook or Bash command**

A hook command or a command run by Claude Code's Bash tool can find out which effort level was set when it started. Claude Code places that level (`low`, `medium`, `high`, `xhigh`, or `max`) in the subprocess environment automatically, under the name `CLAUDE_EFFORT`. Hooks receive the same value in their `effort.level` field.

```bash
echo "effort: $CLAUDE_EFFORT"
```

A script should allow for the variable being absent, because Claude Code doesn't set it when the current model lacks support for the effort parameter.